During a code review, Dana notices new files in a cache folder. They come from a colleague's catalog search tool, built with the Claude Agent SDK and marked `readOnlyHint: true`. Her colleague is puzzled, since he believed the marking would block any attempt to save files.

It does not. Tool annotations in the Claude Agent SDK, which include `readOnlyHint`, `destructiveHint`, `idempotentHint` and `openWorldHint`, are metadata and not enforcement. A tool marked `readOnlyHint: true` can still write to disk if that is what its handler, the function behind the tool, does. This holds in both the Python and TypeScript SDKs.

Each annotation has to stay accurate to the handler, which leaves the team two fixes. They can remove the file-writing code so that the tool really leaves its environment unmodified, or they can drop the hint so that it returns to its default of `false`.